The message "This design system can't be the default yet" in Claude means a step was skipped. An owner of the organization must share the design system with everyone first and set the default afterward. Only one design system can hold that role per organization, and picking another displaces the previous one. The owner has two ways to do it: choose Set as default beside the design system in Settings > Design systems, or switch on Default design system in Share. This applies to the design systems beta on Pro, Max, Ultra, Team and Enterprise.